Running OCR on a scanned PDF so that it becomes searchable, filling a PDF form, pulling out images, adding a watermark, and encrypting or decrypting a file are all assigned to one skill for Claude. So are combining several PDFs into one, splitting them apart, rotating pages, creating new PDFs, and reading or extracting text and tables. The trigger is broad: "If the user mentions a .pdf file or asks to produce one, use this skill." That skill is named `pdf`, and Anthropic publishes it at `skills/pdf/SKILL.md` in the anthropics/skills repository on GitHub.